Dmitri pays the model bill for an insurance quoting agent that is being reworked one specialist at a time. After the latest one became a tool call, he wants a verdict and a sense of what the next piece of work will consume.

The check-in closing step 4 of the skill in Anthropic's single-agent-loop-kit covers both in its Recommend part. It gives one of keep, fix or revert, or more reps (additional eval runs) when the result is unclear, and it states the reason. It then names the next item on the worklist with its token estimate from the baseline, the scored run of the system before changes. The estimate comes from the kit's `estimate.py` script and is shown next to what the current run used, so Dmitri can compare the two figures before deciding.